To enter a sandbox, apply network controls, or inject credentials before each process that Claude Code starts from its own binary, an administrator writes a script with two parts. Setup comes first. The last line hands control over, so the script becomes the Claude Code command it received as arguments:

```bash
#!/bin/sh
# setup goes here
exec "$@"
```

The file needs an absolute location and execute permission:

```bash
chmod +x /opt/corp/launcher
```

This script is the corporate launcher, and Claude Code v2.1.208 or later, outside Windows, finds it through `CLAUDE_CODE_PROCESS_WRAPPER`.